**Worked experiment: comparing summaries across newer Claude models**

A developer wants to see how several models condense the same support chat before choosing one. On-demand compaction, a beta that returns a summary when a request includes the `compaction` parameter, makes this a short Python loop against the Claude API.

```python
import anthropic
from anthropic.types.beta import BetaMessageParam

client = anthropic.Anthropic()

history: list[BetaMessageParam] = [
    {"role": "user", "content": "My bike order arrived without pedals."},
    {"role": "assistant", "content": "Which model did you order?"},
]

for model in ["claude-opus-5-6", "claude-sonnet-5-6", "claude-haiku-5-5"]:
    response = client.beta.messages.create(
        model=model,
        max_tokens=16000,
        betas=["compact-2026-09-04"],
        messages=history,
        compaction={"type": "summarize"},
    )
    print(model, response.stop_reason)
```

All three IDs are supported. The list could grow to include claude-opus-5, claude-opus-5-5, claude-sonnet-5, claude-sonnet-5-5, claude-fable-5, claude-fable-5-1, claude-fable-5-2, claude-mythos-5, claude-mythos-5-1, claude-mythos-5-2 or claude-mythos-preview, as well as certain 4.x models.

To compare token counts, the developer looks inside `usage.iterations`. In a sample `claude-opus-5-6` response for a different, three-message conversation, top-level `input_tokens` and `output_tokens` were both 0, while the entry `{"type": "compaction", "input_tokens": 144, "output_tokens": 276}` carried the summarization's numbers. A comparison built on the top-level fields would miss them.

The production system need not stay on the Claude API. On-demand compaction is also in beta on Microsoft Foundry, Amazon Bedrock, Claude Platform on AWS, and both variants of Claude Models on Google Cloud (Google managed and Anthropic managed).